A consultant maintains Claude API apps for three clients: a florist, a driving school and a printing firm. Each client's Claude Console organization is linked to that client's own Claude Max, Ultra, or Team plan, and each has just spent the monthly API credits that the plan includes. She needs to know whose app is still answering.

The outcome depends on how each organization is funded:

- The florist purchased credits earlier, so requests continue and draw on those purchased credits.
- The driving school has no credits of any kind left, so its API requests stop until the next monthly API credits arrive. Nothing is charged to its Claude plan.
- The printing firm is invoiced through Anthropic sales, so usage beyond the included credits is billed as usual.

Only the driving school faces an interruption, which purchasing credits would end.